**`hover` and `mouse_move` both move the pointer. Can each of them be aimed at an element tag?**

Only `hover` can. The Claude API's browser use tool (`browser_toolset_20260801`) lets `hover` and the five click members (`left_click`, `right_click`, `middle_click`, `double_click`, `triple_click`) take either an element reference or a coordinate. For `mouse_move`, a `CoordinateTarget` is the sole accepted shape:

```json
{ "type": "coordinate", "x": 412, "y": 230 }
```

Both `x` and `y` are integers measured in viewport pixels. The other coordinate-only members are `scroll`, `left_mouse_down`, `left_mouse_up`, and `left_click_drag`. The drag member carries two locations, `from` and `target`, and each of them is a coordinate.